When only one line in an outreach sequence needs to be personalized, such as an opening line, a proof point or a buying signal, a reusable AI snippet can fill it, with a fallback ready if a detail turns out to be absent. In the Enginy plugin for Claude, the marketplace listing gives this task to the ai-snippet-builder skill.